A Claude Code project (public beta) is one conversation in which Claude coordinates tasks as parallel threads, and it reaches plan usage limits sooner than a single session does, especially on a Pro plan. Three things draw on the plan. Running threads are each a full session, and several can run at once. The project conversation spends tokens as Claude reads what threads report and decides what to do next. Threads watching a pull request also use the plan.